**Unexpectedly high Claude Code spend**

Unexpectedly high Claude Code spend on an API or cloud-provider plan usually traces back to one of two causes: long sessions that were never cleared, or Opus left as the default model. The two highest-impact habits to share with developers address those causes directly. One is clearing between unrelated tasks, which the `/clear` command does by starting a fresh session. The other is matching the model to the job, using `/model` to switch.